One step of an agent loop may call for both a reminder, "Request independent reads in one turn.", and a notice, "The shell exited with status 137." On the Messages API they can be sent as two consecutive system messages after the last user message, and the model receives both in the order they appear. For the model to get them on that turn only, each is made a turn-scoped system message with `clear_at: "next_user_message"`, which is in beta and needs the `mid-conversation-system-clear-at-2026-08-21` header.